"Please create a Claude login for me before Monday," an analyst at a storm-alert service writes to her admin. The company reaches Claude through Claude Platform on AWS, the Anthropic-run API platform accessed from an AWS account, and there the Claude Console user doesn't need to be made in advance. The platform provisions it just-in-time at her first sign-in.

She needs to assume an IAM role with the `aws-external-anthropic:AssumeConsole` permission. On the **Claude Platform on AWS** service page in the AWS Console, she then selects **Admin** or **Developer** and clicks **Sign in**. The AWS Console issues a JWT (a sign-in token) and redirects her to `platform.claude.com`. Her session is scoped to the Claude Platform on AWS organization, which she can confirm from the **Account managed by AWS** indicator at the bottom-left of the sidebar.